**I built a custom dashboard for my hillclimb eval run. Can it replace `report.html`, including for approving the grading?**

Treat it as a supplement. The `report.html` that the hillclimb report builder produces remains the deliverable, and it is also the page used for the grading sign-off in `build-eval`, the eval-building workflow. A custom page is for something `report.html` does not show. With the lite report, that could be a chart, the diff on the page, or a dashboard like yours. Have the custom page cover that missing piece and link to `report.html` for the rest. Save it as one self-contained `.html` file under its own name, never `report.html`, in the flow directory.